Keeping a whole class of manufacturing problem from coming back takes a change at the level of the system, not only a fix to the single occurrence. In the 8D report that the Claude for Manufacturing plugin drafts with its root-cause-capa skill, that change is recorded in D7, the discipline titled Prevent recurrence. It draws on a root cause that names what to change, rather than a symptom that only names who to talk to.